Keeping a policy library in step with new rules involves several jobs: monitoring regulatory feeds, screening them against a materiality threshold the user holds, comparing each new rule with existing policies, and following gaps and comment deadlines. One Claude plugin performs all of these and produces proposed policy updates as drafts for someone to review. Anthropic's legal industry guide for Claude lists that plugin as Regulatory Legal.